On revenue recognition, the `journal-entry-prep` skill in Anthropic's finance plugin says to follow the ASC 606 five-step framework for contracts with customers. The points it lists include identifying the distinct performance obligations in each contract, determining the transaction price (including variable consideration), allocating that price to the performance obligations, and recognizing revenue as or when those obligations are satisfied. The skill also says to maintain contract-level detail for audit support.